A build engineer plans to run Claude Code from a script with nobody at the keyboard, feeding it messages from a chat app. Her worry is that it will stop to ask a multiple-choice question or wait for a plan to be approved, and she has drafted a watchdog timer to kill it when that happens.

Claude Code already covers those cases. Her messages come in through a channel, an MCP server that pushes events into a running session and is enabled with `--channels`. When channels run in non-interactive mode with `-p`, tools that need terminal input are disabled, so the session never stalls waiting for input. Multiple-choice questions and plan mode approval are examples of such tools.

Channels are in research preview and need a claude.ai login or a Console API key. They are unavailable on Amazon Bedrock, Google Cloud's Agent Platform, and Microsoft Foundry, and Team and Enterprise organizations must enable them.